`web_fetch_tool_result` is the Claude API response block that carries a web fetch's outcome. It follows a `server_tool_use` block named `web_fetch`, and its `tool_use_id` matches that block's `id`. On success its `content` is a `web_fetch_result` with `url`, a `document` block and `retrieved_at`.

```json
[
  {
    "type": "server_tool_use",
    "id": "srvtoolu_01234567890abcdef",
    "name": "web_fetch",
    "input": { "url": "https://example.com/article" }
  },
  {
    "type": "web_fetch_tool_result",
    "tool_use_id": "srvtoolu_01234567890abcdef",
    "content": {
      "type": "web_fetch_result",
      "url": "https://example.com/article",
      "content": {
        "type": "document",
        "source": {
          "type": "text",
          "media_type": "text/plain",
          "data": "Full text content of the article..."
        },
        "title": "Article Title",
        "citations": { "enabled": true }
      },
      "retrieved_at": "2025-08-25T10:30:00Z"
    }
  }
]
```